**Q: Headers for fetching a chat's messages from the Claude Compliance API. Which ones?**

The Get chat messages endpoint, `GET /v1/compliance/apps/chats/{claude_chat_id}/messages`, takes two headers, and both are strings. The first is `anthropic-version`. The second is `x-api-key`, which is marked optional. `anthropic-version` carries no such marking, so include it in your requests.

With placeholders for the values, a request looks like this:

```
GET /v1/compliance/apps/chats/claude_chat_abc123/messages
anthropic-version: <version>
x-api-key: <key>
```

The chat ID belongs in the path. Options such as `limit` and `order` are query parameters and are not sent as headers.